**Admin transaction tools in the Navan plugin for Claude**

The Navan plugin's Claude marketplace listing includes six admin tools whose names refer to transactions:

```
expense___admin_searchTransactions
expense___admin_getTransactionDetails
expense___admin_getTransactionActivity
expense___admin_updateTransaction
expense___admin_getTransactionReceiptDownloadUrl
expense___admin_getTransactionReceiptOcr
```

Going by their names, one searches transactions, one updates a transaction and four get something about a transaction: its details, its activity, a receipt download URL or receipt OCR (optical character recognition). Each carries the `expense___admin_` prefix used by most of the tools in the Navan listing.